Five areas were picked as the first to work on for Model Context Protocol (MCP) project infrastructure: provisioning of access and accounts, invitations to the organization, the tools for planning and voting, meetings, and Discord notifications together with MCP bridges. A shared GitHub Project board is planned as the place to see each task, who owns it, its dates and its progress. This list came out of the founding discussion of the MCP Infrastructure Working Group.